**The `store` section of `gateway.yaml`**

`store` connects the Claude apps gateway to PostgreSQL, which holds device grants and rate-limit counters. It takes `postgres_url`, supplied as a reference such as `${GATEWAY_POSTGRES_URL}` rather than written in directly, and the optional keys `max_connections`, `connect_timeout_seconds` and `readiness_grace_seconds`. The last of these keeps the gateway passing its readiness check through a database failover.

```yaml
store:
  postgres_url: ${GATEWAY_POSTGRES_URL}
  # max_connections: 5
  # connect_timeout_seconds: 5
  # readiness_grace_seconds: 300
```